**`auto` plus an explicit request for a tool**

`tool_choice` at `auto`, combined with a `user` message that names a tool, is the Claude Messages API method for getting a specific call without forcing it. It works on every model. Claude might still reply without calling the tool, so inspect the response for a `tool_use` block. These Python arguments to `client.messages.create` assume that `get_weather` is defined in `tools`:

```python
tool_choice={"type": "auto"},
messages=[{
    "role": "user",
    "content": "What's the weather like in London? Use the get_weather tool in your response.",
}],
```